**Upgraded from Claude Haiku 4.5 to Claude Haiku 5.5, same code, thinking on, full history passed back. Why might later turns carry more input now?**

The default for old thinking blocks differs between those two models. On Claude Haiku 4.5 and every earlier Haiku model, the Claude API automatically strips previous turns' thinking blocks from the history you pass back. Claude Haiku 5.5 keeps them by default.

Kept blocks become part of later requests' input, where they count toward the context window like any other input tokens and are billed as input tokens. To override the Claude Haiku 5.5 default and remove them, use thinking block clearing.